Header merging in the `anthropic` Python SDK 1.x follows a last-entry-wins rule. When a later entry has the same name as an earlier header, it replaces that header, and the casing of the two names plays no part in the match. Headers that the SDK sets itself are subject to the same replacement. In the example, both keys name one header, so the later value `"b"` is the one sent.

```python
client.with_options(default_headers={"X-Team": "a", "x-team": "b"})
```